**I'm sitting in the `ant` chat with a stalled tool call and need to archive other sessions to free workers. If I quit the chat, is my session gone? (Self-hosted Claude Managed Agents, Compose stack.)**

No. Pressing Ctrl+C only closes the chat view, and the session keeps running. Leave the chat that way, archive the sessions that you don't use from the same terminal, and connect again with the ID stored in `SESSION_ID`:

```bash
ant beta:sessions archive --session-id <session-id>
ant beta:sessions connect "$SESSION_ID"
```

Run the archive command once per unused session. The stack has 10 workers, each running one session's sandbox container at a time, and your stalled tool call completes when one of them takes your session.